**Q: I'm nervous about turning Publishing off in our Claude organization. Will it wipe the library or break what people have shared with their teammates?**

Nothing is deleted. When you set **Publishing** to "Off" in the "Policy" tab of Organization settings > Plugins & skills (Team and Enterprise plans), skills and plugins that were already published remain in the library until an owner removes them. Shares with specific people or groups aren't affected.

Two things do change beyond users losing the "Publish to org" button. Any publish in progress at that moment is stopped, and its author has to publish it again. Skills shared organization-wide under the older **Share with organization** setting are hidden from everyone but their authors while Publishing is off.